At a youth literacy charity, the executive director notices something odd. One coordinator gets excellent drafts from Claude, another gets mediocre ones, and both spend time describing the reading program again whenever they open a new conversation. He wants to know why the results are so uneven.

Anthropic's on-demand webinar "Claude for Nonprofits: Moving Your Workflow Beyond Chat" describes this pattern. It calls chat "the fastest way to get something useful out of Claude" and says chat is also where most nonprofit teams stop. According to the webinar, stopping there has three consequences: every conversation starts from zero, output depends on whoever is writing the prompt, and the techniques the best people figure out never reach the rest of the team. The director's two coordinators show the first two. The webinar's answer is to move work past chat into Projects, Skills and Connectors.